# How to get the keys that verify a workload authorization grant

Anthropic signs each workload authorization grant, the JWT that lets an agent in Claude Managed Agents obtain an access token from your OAuth authorization server (beta, available by request). To check that signature, your server needs the right public key. These steps find it.

1. **Decode the header.** It names the algorithm, the token type and the key ID:

   ```json
   {
     "alg": "ES256",
     "typ": "oauth-wag+jwt",
     "kid": "key-..."
   }
   ```

2. **Match the issuer before any fetch.** The `iss` claim is the customer's issuer URL, set by Anthropic, for example `https://identity.anthropic.com/issuers/iss_abcdefghijklmnopqrstuv`. Its final ID is opaque and also appears as the `tenant` claim. Continue only if `iss` matches a customer issuer that you have already stored.

3. **Read the discovery document.** Request `/.well-known/openid-configuration` under the issuer URL.

4. **Confirm the document's issuer.** Its `issuer` value must equal the customer issuer URL.

5. **Fetch the key set.** Download the keys from the document's `jwks_uri`, then select the key that the header's `kid` identifies.

6. **Keep the set current.** The keys rotate on Anthropic's side. Refresh your copy regularly, and also each time a grant arrives with a `kid` that your server doesn't recognize.

For the example issuer, the discovery document is at:

```
https://identity.anthropic.com/issuers/iss_abcdefghijklmnopqrstuv/.well-known/openid-configuration
```